**Q: My Evernote account is a mess, with notes in the wrong notebooks and tags I named badly years ago. Can Claude's Evernote plugin help with tidying up?**

Organizing the account is one of the features in the Evernote plugin's Claude marketplace listing. The plugin works through the Evernote MCP server, which connects your Evernote account to AI tools. For misplaced notes, it can move notes between notebooks. For tags, it can add and remove them, rename them, and re-parent them, which means changing the parent tag that a tag sits under. It can also create new notebooks and Evernote Spaces as your work grows.